**Q: Am I right that `archived_at` on the `anthropic_beta_workspace` data source comes back null for a live workspace? And what formats do the other timestamp and the color use?**

Yes. In the Anthropic Terraform provider's `anthropic_beta_workspace` data source, `archived_at` is `null` if the Workspace is not archived. For an archived Workspace it holds an RFC 3339 datetime string indicating when the archiving happened. `created_at` uses the same RFC 3339 datetime format and records when the Workspace was created. As for the color, `display_color` is a hex color code, and it is the color that represents the Workspace in the Anthropic Console. All three are read-only String attributes.